**Q: We have more than 500 wallets in Tres Finance. I saw `limit: 500` in the ERP rule skill's wallet query, so the extra ones get dropped, don't they?**

A: They shouldn't be. The tres-erp-rule-suggestions skill (TRES Finance plugin for Claude Code) tells Claude to paginate with `offset` whenever `totalCount` exceeds 500. The query that feeds `wallets.txt` is:

```graphql
query {
  internalAccount(limit: 500) {
    totalCount
    results { id parentPlatform identifier name tags }
  }
}
```

Wallets are fetched as `internalAccount` records, and `totalCount` shows whether more pages are needed. The file opens with a `WALLETS (N total):` header, and each wallet follows on its own line in the form `<parentPlatform>:<identifier> (<name>) [tags: ...]`.